Seven things get examined when one HubSpot deal is audited in Anthropic's worked cleanup example. They are the date of last activity, the next-step field, the deal's stage, its close date, its amount, the contacts associated with it, and the hygiene of its notes. Together these items cover every field check in `cleanup-checklist.md`, a reference file of the crm-autopilot skill in the Small Business plugin.